**160.79.104.0/21 is only part of an outbound allowlist**

`160.79.104.0/21` carries a mix of the requests Anthropic sends to customer systems, but it isn't sufficient as the only allowed range. Each listed kind of traffic has a second possible source: `153.61.208.0/21` for file downloads, and `153.61.216.0/21` for others such as webhooks and connectors. A rule for `160.79.104.0/21` matches neither. Adding `153.61.208.0/20` takes in both smaller ranges at once.